An engineer testing a Claude-based insurance claim triage tool sees a low score on one case in the eval report. She wants to read the conversation, but there is nothing to click. Her home-made runner saved scores and discarded the conversations.

The report builder used by `/claude-api build-eval` reads two files from every variant directory (one directory per tested version of the app), and they do different jobs. `results.jsonl` holds per-case scores, performance metrics such as latency, and tags. Without it the report has no data. `traces/<id>_rep<k>.json` holds the transcript of one case at one repetition. Without it there is no click-through, and the app's behaviour can't be audited.

Her symptom matches the missing trace files. The fix is to have the runner write `traces/<id>_rep<k>.json`, a JSON list of conversation turns, for each case alongside its `results.jsonl` row.